**Why Gradle, Maven and Bazel need help with a sandbox proxy**

A failed direct connection, or a 407 from a proxy that received no token, is what Gradle, Maven or Bazel's gRPC remote cache would meet in a proxy-filtered sandbox that relied on environment variables alone. The cause lies in the JVM these tools run on: `HTTPS_PROXY` and `NO_PROXY` are ignored, the proxy is chosen from the `https.proxyHost` system properties, and `java.net.Authenticator` is the sole route for a proxy credential. That gap is the reason Anthropic Sandbox Runtime (srt) treats JVM tools as a special case on macOS and Linux.